A pottery studio's class-reminder writer stopped reaching the Claude API after an upgrade to its identity server. The tokens now name their issuer as `https://id.example.com/`, while Claude Platform has `https://id.example.com` on record.

That final slash is enough. Workload Identity Federation exchanges a signed JWT for a short-lived Anthropic token only if the JWT's `iss` claim equals the registered `issuer_url` byte for byte, including scheme, port and any trailing slash. One mismatched character fails verification, and the response is a `401` `authentication_error` reading `Authentication failed`.

Print the claim from the token that was sent:

```bash
jq -rR 'split(".")[1] | gsub("-";"+") | gsub("_";"/") | @base64d | fromjson | .iss' <<< "$JWT"
```

Compare the output with `issuer_url` character by character, then bring the two values into exact agreement.